The **Code review** card is how the findings of `/code-review` appear in local, SSH, and WSL sessions in the Code tab of the Claude Desktop app. `/code-review` is the prompt box command that has Claude review your changes before you commit. The card groups the findings by file, and its **Apply fixes** button asks Claude to fix the ones that are still open.